To cache tool definitions along with a system prompt in the Claude API, one marker on the final system block is enough. A marker covers the rendered prompt up to its position, and a request is rendered with `tools` first, `system` second and `messages` last. The tools are therefore already part of the prefix when the system prompt ends. The marker that sets this prompt caching breakpoint is the following field:

```json
"cache_control": {"type": "ephemeral"}
```